**The playbook in `legal.local.md`**

`legal.local.md` holds the playbook that Anthropic's Legal Productivity Plugin treats as the heart of its contract review system. The playbook defines three things. Standard positions are the organization's preferred contract terms. Acceptable ranges are what the team can agree to without escalation. Escalation triggers are terms that require senior review or outside counsel. The plugin's default playbook examples reflect U.S. legal positions and jurisdictions, so teams under other legal systems must customize the playbook before relying on the analysis.